About 440–520 credits for an 11–13 second segment with audio is a price the QuickDesign skill considers reasonable for iteration, and it is one of four requirements behind the model choice in its UGC video pipeline. The other three are an integer duration grid of 4–15s, an audio reference (`audio_urls`) that holds voice character steady across segments with no text-to-speech chain, and labels such as `@Image1` and `@Image2` that fix identity and setting. According to the skill, just one currently active model meets all four, so the default is `seedance-2.0-r2v` (Seedance 2.0 reference-to-video).